A junior advisor preparing for her first solo review has five open follow-ups for a retired client. A later note mentions the client "visiting the attorney," and she is tempted to treat the trust amendment as finished.

The estate-and-tax-brief skill, part of Anthropic's Claude for Financial Advisors plugin, does not let Claude make that leap. In the brief's CRM recap, each action item carries its own status on its own line: done, not done, or "no update since it was logged." The status comes from the CRM record itself, so an item the record doesn't show acted on gets the no-update status, never "done" inferred from a later note. The recap also may not describe a meeting the CRM doesn't record. A single closing line saying no updates are available isn't enough, because the advisor reads the list item by item.